**`--resume`, `--continue`, and Remote Control commands in 2.1.110**

`--resume` and `--continue` started resurrecting scheduled tasks in Claude Code 2.1.110 on April 15, 2026, provided those tasks had not expired. The same release extended three slash commands to Remote Control clients, meaning mobile and web: `/context`, `/exit`, and `/reload-plugins`.

```bash
claude --resume
claude --continue
```